**Containing the network reach of model-directed code in self-hosted Claude Code**

Sessions in a Claude Code self-hosted environment (public beta, Team and Enterprise plans) run arbitrary code inside your network, and two controls limit where that code can connect. To avoid a loopback address shared with the host or neighboring containers, assign every runner container a separate network namespace. To restrict what runner and session containers can reach outbound, set rules at your own network boundary for each environment without exception; that policy is default-deny egress.